Zoom's "Send app notifications" API shows up under a read scope as well as a write scope in the list of classic OAuth scopes kept by the Zoom plugin for Claude, found in Anthropic's knowledge-work-plugins repository. Both scopes belong to the Special&ChatBot category. The one for viewing chat app notifications is `app:notification:read`, and the one for viewing and managing them is `app:notification:write`.